**Q: I went looking for a "created" and a "deleted" event type for Claude Code onboarding guides and only found an "updated" one. Are creations and deletions just not recorded?**

They are recorded, under that one type. In the Claude Compliance API feed, `claude_code_team_onboarding_guide_updated` covers a Claude Code team onboarding guide being created, updated or deleted. The required `action` field states which change was applied: `"created"`, `"updated"`, `"deleted"` or `"unspecified"`.

Filter by the activity type, then branch on `action` in your own code:

```
GET /v1/compliance/activities?activity_types[]=claude_code_team_onboarding_guide_updated
```

Handle `"unspecified"` as well as the three named changes. Each record also has a required `actor` and a required `guide_short_code`, which identifies the guide.